On a data-flow write-up for a hiking-trail description tool, one field asks, "Who processes the text we send?" The developer types "Google," since the tool calls Claude Models on Google Cloud (Anthropic managed), and then hesitates over the words in parentheses.

The correct entry is Anthropic. On Claude Models on Google Cloud (Anthropic managed), Anthropic is the data processor, and the data retention policy is the same as for the first-party Claude API. Whatever the developer already noted about retention on `api.anthropic.com` carries over. For example, retained data is never used for model training without the customer's express permission.

"Google" would be right for a different offering. With Claude Models on Google Cloud (Google managed), the cloud provider is the data processor, and that platform's own retention and compliance policies describe the equivalent controls.